Claude for Teachers, Anthropic's free offering for US K-12 educators, lets teachers create new lesson plans or update existing files on their desktop using Cowork. For this planning, Claude draws on Learning Commons for state standards and on materials from Illustrative Mathematics and OpenSciEd. Anthropic's example prompt asks for a 45-minute 7th grade math lesson on solving two-step equations from a teacher who uses Illustrative Math.